# Design note: when a Claude Office add-in first contacts a connector

On third-party platforms, Claude for Excel, PowerPoint, Word, and Outlook reach remote MCP servers called connectors. An entry in the `mcp_servers` array has four fields. `url` is mandatory and holds the `https` endpoint to which each MCP request is sent by `POST`. `label` names the server in the "Connectors" menu and falls back to the URL's host and path. `headers` travel with every MCP request. `discover` decides whether users sign in with OAuth, and with that, when traffic begins.

**User-initiated (`discover: true`).** The menu lists the server with a "Connect" button, and nothing is sent to it until the user selects that button. After sign-in, each request carries `Authorization: Bearer` with the user's token in addition to any `headers`. As long as the add-in holds the token, it connects on every load.

**Immediate (`discover: false`).** The connection opens as the add-in loads, using the configured `headers` alone. There is no "Connect" button; a failure shows "Connection failed" beside a retry button.

**Unspecified.** The presence of `headers` picks the default: `false` with them, `true` without them.

**Servers from the Enterprise Admin Console.** These have no `discover` field at all. One without headers always offers a sign-in. One that has headers and no OAuth setting connects as soon as the add-in loads.